**Questions and answers about "Claude with Amazon Bedrock" on Claude Academy**

*Is there an Anthropic course for people who use Claude with Amazon Bedrock?*
Yes. It is called "Claude with Amazon Bedrock" and is offered by Claude Academy at academy.claude.com.

*Which subjects does it teach?*
Its modules are about working with the API, prompt evaluations, prompt engineering, tool use, Retrieval Augmented Generation, features of Claude, Model Context Protocol and agents.

*How many quizzes are there?*
The total is 8, and that count includes the final assessment quiz. The other seven are on working with the API, prompt evaluations, prompt engineering, tool use, Retrieval Augmented Generation, features of Claude and Model Context Protocol.

*Does the course have a badge?*
It offers a completion badge, listed after the final assessment quiz.

*Can I learn MCP in this course?*
One module is devoted to Model Context Protocol (MCP), the open standard. It begins with "Introducing MCP", "MCP clients" and "Project setup", then continues with "Defining tools with MCP", "The server inspector" and "Implementing a client".

*Does the MCP module go beyond tools?*
It does. Resources get two lessons, "Defining resources" and "Accessing resources". Prompts get two as well, "Defining prompts" and "Prompts in the client". An "MCP review" lesson and the quiz on Model Context Protocol finish the module.